**Deciding whether a request fits 3D Print Designer**

The Claude marketplace plugin 3D Print Designer ships with two components, 3d-print-designer and Pagespool for OpenSCAD. The description of 3d-print-designer states when it should be used, and the questions below follow from that description and from the plugin's listing.

*Is the object a functional part meant for a 3D printer?* This is the first condition that 3d-print-designer names. Its examples are a bracket, box, holder, stand, hook, spacer, knob or adapter. They are introduced with "such as", so they illustrate the kind of part and are not presented as a closed list.

*How does the request arrive?* Two routes are covered. In one, the person needs such a part and describes it in words. In the other, the person asks for an STL or 3MF file of one. Either is a stated reason to use 3d-print-designer.

*Which file type is wanted?* The plugin's listing offers an STL or 3MF file for the user's 3D printer in return for a description of the part. A request for either format matches what the listing promises.

*What does the plugin connect to?* The Pagespool for OpenSCAD component connects to api.pagespool.com. That is the one connection address shown among the plugin's included items.

Someone who wants a printed hook or adapter, can explain it in a sentence or two, and needs it as STL or 3MF has a request that 3D Print Designer was listed to handle.